**The moment a bucket is bound to one organization**

Ownership in the cloud stays with the customer, but from a certain point the bucket is bound to the Anthropic organization of the platform that serves them. Amazon S3 and Google Cloud Storage behave the same in this respect. A platform should keep it in mind before creating the linked workspace, and should speak with its account team beforehand while Enterprise Frontier Safeguards (EFS) on Claude Platform is in beta. The point at which the binding starts is the bucket's first successful attach.